**Asker:** We share one `AnthropicClient` across a big Java codebase. I own a single Claude API call and want it checked for badly typed responses, without touching how the shared client is built. Possible?

**Expert:** Yes. The Anthropic Java SDK accepts a `RequestOptions` object as the second argument to `create`, and response validation, the upfront check that a response is well-typed, can be switched on there:

```java
import com.anthropic.core.RequestOptions;
import com.anthropic.models.messages.Message;

Message message = client
    .messages()
    .create(params, RequestOptions.builder()
        .responseValidation(true)
        .build());
```

The option is per-request, so it covers your call alone. Without validation, the SDK throws `AnthropicInvalidDataException` for a mistyped property only when code directly accesses it.